Knitting patterns mix written rows with stitch grids, and the developer of a craft app is unsure which of the two Claude would get from a pattern PDF. The fallback plan is to screenshot each page by hand and paste the wording underneath.

PDF support in the Claude API performs that pairing itself. After a file arrives in a `document` content block, the system renders every page as an image. It also pulls out each page's text and supplies it next to the matching image. A model such as `claude-opus-5-6` therefore works from text and pictures together, so both the row instructions and the grid reach it.

All active models support PDF processing. Since the feature depends on Claude's vision capabilities, the limitations of other vision tasks apply to it as well.